To keep untrusted clinical note text away from write and network tools, Anthropic's clinical-note-extract skill (in the experimental Claude for Healthcare plugin) gives its workers an empty tool list, `tools: []`. To prevent in-context batching and the recall collapse that the README links with it, the skill hands each worker a single note in a clean context. These workers are instances of the `note-extract-worker` subagent, whose definition ships in `agents/note-extract-worker.md` and whose 7 hard rules are in `references/rules.md`.